A public library's IT volunteer runs an agent that works an old catalog program on a desktop. It was built on Claude Haiku 4.5 with the `computer_20250124` tool. Pointed at Claude Haiku 5.5, the first request fails with a 400 error.

The capability involved is computer use, and Claude Haiku 5.5 still supports it, but through a different declaration. Any request to Claude Haiku 5.5 that declares `computer_20250124` returns a 400 error. The supported route is the `computer_toolset_20260801` toolset, entered in `tools` as:

```json
{ "type": "computer_toolset_20260801" }
```

Moving to it also means dropping the `computer-use-2025-01-24` beta header and making further request and agent-loop changes.

One platform has a second option. On Amazon Bedrock, Claude Haiku 5.5 also accepts the `computer_20251124` tool, sent with the `computer-use-2025-11-24` beta header.